**`~/.claude/settings.json` and sandbox read access in Claude Code**

`~/.claude/settings.json`, on the machine that runs the session, is the file to edit when choosing what sandboxed shell commands can read in both Claude Desktop and terminal sessions of Claude Code.

* **Hide a location**: add a `deny` entry for its path to `sandbox.credentials.files`, such as `~/.aws` or `~/.claude/.credentials.json`.
* **Make a default-hidden location readable**: add its exact path to `sandbox.filesystem.allowRead`.

If your organization restricts `allowRead` to managed settings, your administrator has to add that entry.